**Briefing: Console API keys limited to viewing and testing telemetry destinations**

On December 16, 2026, Anthropic's Claude changelog published an entry titled "Console API keys can now only view and test telemetry destinations." The entry was filed under the department "IT and admins" and the account type "API".

**What changed.** A Console API key no longer works for adding, changing or deleting a telemetry destination. Two actions remain open to it: viewing a destination and testing one.

**Which keys are covered.** The limit applies to API keys, and the changelog names Admin API keys as included. An Admin API key can view and test telemetry destinations, but it can't add, change or delete them.

**What to use instead.** Anthropic lists three routes for adding, changing or deleting a destination:

1. The OpenTelemetry settings in the Console.
2. An admin sign-in to the ant CLI, the command-line tool whose commands begin with `ant`.
3. A service account's admin token, meaning a token with `org:admin`.

The dividing line in the entry runs between API keys on one side and admin roles on the other. Work that only looks at or tests a telemetry destination can stay on an API key. Work that creates, edits or removes one has to move to the Console, the admin CLI sign-in or the service account token.